**Reading a minimal Claude for Foundation Models program line by line**

The Swift listing below sends one prompt to Claude through Apple's Foundation Models framework, using the beta Claude for Foundation Models package.

```swift
import FoundationModels
import ClaudeForFoundationModels

let model = ClaudeLanguageModel(
  name: .sonnet5,
  auth: .apiKey(ProcessInfo.processInfo.environment["ANTHROPIC_API_KEY"] ?? "")
)

let session = LanguageModelSession(model: model)
let response = try await session.respond(to: "Plan a 4-day trip to Buenos Aires.")
print(response.content)
```

**The `ClaudeLanguageModel` initializer.** Everything starts with this type. The listing supplies `name` and `auth` only, but `baseURL`, `timeout` and `serverTools` are accepted as well. With `baseURL` omitted, the default `https://api.anthropic.com` applies.

**The `auth:` argument.** The key comes from the `ANTHROPIC_API_KEY` environment variable, an arrangement meant for development. App Attest doesn't work in the Simulator, and developing without it calls for a Developer API key from the Claude Console, scoped to one workspace. A shipping app must use App Attest or a proxy on the developer's own back end.

**The session.** `LanguageModelSession(model:)` receives the Claude model as it would any Foundation Models provider.

**The `respond(to:)` call.** At this point the prompt leaves the app and travels directly to the Claude API. Apple does not sit in that path, and it sees neither the question about Buenos Aires nor the itinerary that comes back.

**The result.** `response.content` holds the reply, which the last line prints.

To study a full program that streams, open `Examples/ClaudeExample` in the package's repository. That command-line target writes a chat turn to the terminal as it streams, and its `--search` flag enables server-side web search for the turn. A macOS 27 host is required to run it.